Every Friday, a marketing consultant owes his client a short account of the week's progress. The work was spread over many Cowork sessions, and reconstructing the order of events from recollection takes longer than he would like.

The Cowork Memory plugin includes `timeline-report`, a skill that generates a chronological report of what happened across sessions. Because the report runs in time order and spans multiple sessions, it suits a question about a whole week of work. The skill is meant for requests such as "what have we done this week", "give me a history", "summarize what happened" and "what changed recently". With Cowork Memory installed, the consultant can ask "what have we done this week" on Friday and use the resulting report as the starting material for his client update.